/org-planning is a skill in the Human Resources plugin for Claude Cowork. Its job covers three areas: headcount planning, org design and team structure optimization. It sits in the plugin alongside /performance-review, which handles the separate task of structuring a performance review. If an admin manages plugins for the organization, the plugin that carries /org-planning might not be available yet.